**Quick list, please: what's editable on a Managed Agents session after creation?**

Among the agent-configuration fields in Claude Managed Agents, exactly two are editable: `tools` and `mcp_servers`. You change them with `sessions.update()`, and the session must have the status `idle`, so interrupt a `running` one first. Each array that you send replaces the existing one in full.

Three session fields sit outside that rule: `title`, `metadata` and `budget` each have their own session-update path. A budget's amount is given in cents, so "500" is $5.

The remaining agent fields, `model`, `system` and `skills`, can differ from the agent's values only if you set them with `agent_with_overrides` when creating the session. `vault_ids` is also create-only.